**Q: I've been assuming the QuickDesign skill always pre-renders the avatar with the product before making a video, since that seems like the correct method. True?**

Not always. The QuickDesign skill in anthropics/claude-plugins-community says neither of its two paths is universally "right". Banana pre-stage renders avatar and product as one Nano Banana image before Seedance R2V (reference-to-video) runs. Direct multi-ref R2V passes them as separate references and lets Seedance compose them.

For first-time UGC with a new avatar and a new product, the skill names banana pre-stage the safer default. For repeat work where the avatar's identity is known to render cleanly, it considers direct multi-ref R2V fine. Whichever path Claude takes, the skill tells it to state that in the plan summary so you can flip it before generation.